**Q: At which points in a Claude session does the Scapegoat plugin hook in? I'm new to plugins and don't know the event names.**

A hook is something that runs when a particular event happens. Scapegoat's listing in the Claude marketplace shows four of them:

- `PreToolUse` runs before a tool call.
- `SessionStart` runs when a session starts.
- `Stop` runs when Claude finishes responding.
- `SubagentStart` runs when a subagent starts.

Two of the four are tied to beginnings, one for the session and one for a subagent. Of the other two, `PreToolUse` comes ahead of a tool call, and `Stop` comes at the point where Claude's response is finished.